# Questions and Answers: Roles on AI-Forward Teams at DoorDash

These answers summarize what DoorDash co-founder Andy Fang told Boris Cherny, creator of Claude Code, in an Office Hours conversation.

**Does team size matter?**
Fang said smaller teams had proved a great accelerant in DoorDash's AI-driven development. When each person owns one thing or a couple of different domains, less coordination with teammates is required.

**Must everyone be a domain expert?**
No. DoorDash encourages people to be as fluid across the codebase as possible. Many of its mobile engineers are now encouraged to try becoming more full stack, a shift Fang described as a lot more accessible than it was even a year before the conversation.

**Are specialists still needed?**
Yes, though far fewer of them. Using iOS as his example, Fang said experts remain necessary for particular parts of the architecture, for how memory is managed, and for latency and performance. A whole team does not have to be iOS experts. The few who are can serve as gatekeepers, building agents that check for those concerns or recording their architectural principles in MD (markdown) files, while many more people work as generalists.

**What changes between engineers and designers?**
An engineer historically spent a lot of time getting a design pixel perfect. In the arrangement Fang called really powerful, engineers deliver a workable state and the designer finishes the pixel-perfect work self-sufficiently.

**Is there a principle behind these changes?**
Fang named self-sufficiency. DoorDash has generally found that the more self-sufficient a team or an individual is, the faster it can move, and he said this is the philosophy the company pushes when encouraging people to be more AI forward.